An administrator who needs to give a machine its first Claude Code administrator policy, because a guide for Claude Desktop on third-party (3P) calls for a key or variable, can adapt a short template. An environment variable goes where the `HTTPS_PROXY` line is, while a key takes over the position of the whole `env` block. The `parentSettingsBehavior` line stays as `"merge"` in both cases.

```json
{
  "parentSettingsBehavior": "merge",
  "env": {
    "HTTPS_PROXY": "http://proxy.example.com:8080"
  }
}
```

The result is the machine's Claude Code managed settings file, `managed-settings.json`.